**A missing entry in the admin portal navigation**

An organization owner in Claude for government who looks for the balance, spend caps or seat allocation may find no entry for them in the navigation of the organization admin portal. There are two things to check. Either the billing account (the pool of funds that pays for organizations in the tenant) is not active, or the owner's organization is not active on it. Both have to be active for the Billing tab to show.